# The shape of messages for Claude on Amazon Bedrock

Conversations with Claude through the Amazon Bedrock `converse` method are made of messages, and there are two main types. A *user message* has the role `"user"` and holds content that you want to feed into the model. An *assistant message* has the role `"assistant"` and holds content that the model has produced. In a chat window, the typed line "Define quantum computing" would be the user message, and the AI reply beneath it would be the assistant message.

In Python, a user message is a dictionary with two keys, a role and a content list:

```python
user_message = {
    "role": "user",
    "content": [
        {"text": "What's 1+1?"}
    ]
}
```

Wrapping one short question in a list can look overly complex at first. The reason is that a single message may contain different types of content: text, images or other media types. The list is what makes multimodal requests possible, meaning requests that combine more than one kind of content. One user message could, for instance, hold an image block in png format with its source bytes, followed by a text item that asks "What's in this image?".

Both message types share this structure. The assistant message that Bedrock sends back follows the exact same format as the user message, with a role and a content list, and only the role differs. That consistency is useful when one exchange grows into a conversation. You alternate user and assistant messages, and you chain multiple requests together to carry the conversation further.